**Q: I just heard about Claude Cowork and I learn better from a structured course than from poking around. Does Anthropic have one?**

Yes. Claude Academy, at academy.claude.com, offers a course called "Introduction to Claude Cowork". Its lessons are arranged in four groups, in this order:

1. "Meet Claude Cowork"
2. "Make Claude Cowork yours"
3. "Use Claude wherever you work"
4. "Sharing and safety in Claude Cowork"

After those four groups comes a closing section named "Check your understanding", which holds the course quiz. The sequence starts with what Claude Cowork is and how to set it up, moves on to customizing it, covers Claude in Chrome and Claude for Microsoft 365, and ends its lessons with working safely and sharing with a team.